# How to Check a Session's Result and Usage on Google Cloud (Anthropic Managed)

This procedure uses curl and the beta Get Session endpoint to fetch one Managed Agents session through Google Cloud (Anthropic managed), then reads its evaluation and consumption data.

**1. Send the request.** The Google Cloud project and the workspace ID are both part of the URL path, and `gcloud` supplies the access token.

```bash
curl https://claude.googleapis.com/v1/projects/$ANTHROPIC_GOOGLE_CLOUD_PROJECT/locations/global/workspaces/$ANTHROPIC_GOOGLE_CLOUD_WORKSPACE_ID/invoke/v1/sessions/$SESSION_ID \
    -H 'anthropic-version: 2026-10-21' \
    -H 'anthropic-beta: managed-agents-2026-04-01' \
    -H "Authorization: Bearer $(gcloud auth application-default print-access-token)"
```

**2. Read `outcome_evaluations`.** This array holds entries whose `type` is `outcome_evaluation`. An example entry:

```json
{
  "completed_at": "2026-03-15T10:02:31Z",
  "description": "Produce a 2-page summary as summary.md",
  "explanation": "All five sections present with inline citations.",
  "iteration": 0,
  "outcome_id": "outc_011CZkZRSw2kEfs6ncTVmjxP",
  "result": "satisfied",
  "type": "outcome_evaluation"
}
```

Look at `result` first, then at `explanation` for the accompanying text.

**3. Read token counts in `usage`.** The fields are `input_tokens`, `output_tokens` and `cache_read_input_tokens`. A nested `cache_creation` object splits into `ephemeral_1h_input_tokens` and `ephemeral_5m_input_tokens`.

**4. Read tool activity and cost.** Under `usage.server_tool_use` you find `web_fetch_requests` and `web_search_requests`. Under `usage.list_cost` you find `amount` and `currency`, for example `{"amount": "2500", "currency": "USD"}`. The amount is a string, so convert it before doing arithmetic.

**5. Read timing.** `active_seconds` appears in two places: inside `usage` and inside the separate `stats` object. `duration_seconds` is found in `stats`.